A logistics route planner fetches a worker's history the instant the worker appears, then starts listening for updates. Sometimes the history comes back empty and the opening message never shows up at all.

The order of the two calls is the problem. In Claude Managed Agents (beta), a session thread's stream doesn't replay earlier events. For a workflow run's thread, the event list can also be empty just after `session.thread_created`, since the server writes the thread's first event afterward. An event written between the list call and the stream opening is missed by both.

Reverse the steps:

1. Open the thread's stream at `/v1/sessions/{session_id}/threads/{thread_id}/stream`.
2. List the thread's events and remember each `id`.
3. Read the stream, skipping any event whose `id` the list already returned.

Events from before the connection come from the list, later ones come from the stream, and the `id` check removes the overlap.